Scientists who want structured help choosing a research problem can get it whether they work in Claude.ai or in Claude Code. Those in Claude.ai download a ZIP file and upload it as a skill. Those in Claude Code run `/plugin marketplace add anthropics/life-sciences` followed by `/plugin install scientific-problem-selection@life-sciences`. Either route delivers scientific-problem-selection, the Scientific Problem Selection skill.